**Two things needed for server-side compaction?**

*I added the `compact-2026-01-12` beta to my Claude tool runner agent, hoping long conversations get compacted on the server. A colleague says that's only half the setup.*

Your colleague is right. Server-side compaction with the SDK tool runner (itself a beta) takes two pieces together:

- the beta `compact-2026-01-12`
- a `compact_20260112` edit inside `context_management`

Mind the spelling: the beta name uses hyphens, while the edit uses an underscore and an unbroken date.

Keep this setup separate from the runner's other route, compacting at a moment you choose with `compact_before_next_turn()` or `compactBeforeNextTurn()`. Those methods need the beta `compact-2026-09-04` instead.